**Q: If I set `order_by` to a metric and don't specify a direction, I get the biggest values first, yes?**

Yes. In the beta organization Analytics API of the Claude platform, sort direction is expressed by `BetaAnalyticsOrder`, which is either `"asc"` or `"desc"`. When `order_by` names a metric, the request is a top-N ranking and the direction defaults to `desc`. For the endpoint's own sort column, the default is `asc`. The direction applies to whatever `order_by` names, and when `order_by` is omitted, it applies to the endpoint's default sort field. The default direction thus depends on what is being sorted, so check which case a request falls under.